**I'm new to the Zoom API, and we ran a webinar last week. How do I get a report of the people who took part?**

Use the Webinar Participants Report. According to the REST API Reports reference in the partner-built Zoom plugin for Claude, found in the GitHub repository anthropics/knowledge-work-plugins, the request is:

```bash
GET /report/webinars/{webinarId}/participants
```

The part in braces, `{webinarId}`, is a placeholder that you replace with the ID of your webinar. Note that the path goes through `/report/webinars/`. Meetings have their own, similarly shaped endpoint, `GET /report/meetings/{meetingId}/participants`, which serves the Meeting Participants Report.